**Instructions first, answers later**

Grace runs an internal workshop for engineers. She wants an exercise with steps that attendees can follow and a way for them to check their conclusions, without spoiling the result early.

Two files in the support-desk example of Anthropic's single-agent-loop-kit cover this. `RUNBOOK.md` explains how to run the kit on the example, which starts as a router plus six subagents in `app/`, left with its gaps in so that it can be audited. `ANSWER-KEY.md` lists the verdict that each subagent was built to deserve, since the example was designed so that every subagent has a known right answer. The instruction for the answer key is to read it after the audit. Grace can have attendees follow `RUNBOOK.md`, reach their own verdicts on the six subagents, and only then open `ANSWER-KEY.md`.